Getting Claude working in a pilot Slack channel on the first day follows a fixed sequence. An admin begins by pairing the workspace, then creates an account for Claude Tag in GitHub and every other tool it will use. Funding usage, launching and setting limits come third. Next, the `Who can tag Claude` row on the Claude Tag page settles who may use it at all. The pilot channel then gets its access bound and its instructions written, and a single test task closes things out. Together these steps form Claude Tag's day-one checklist.